A developer building an internal dashboard for a publishing house is defining a data class for the reply she gets after putting away a thread of Claude Managed Agents on Amazon Bedrock. She had assumed the reply would be a bare confirmation and left the class nearly empty.

The beta Archive Session Thread endpoint on Amazon Bedrock returns the whole thread: a `BetaManagedAgentsBedrockSessionThread` object, which describes one execution thread within a session. Its `type` is `"session_thread"`. The other fields are:

- `id`, `session_id` and `parent_thread_id`, which identify the thread, its session and its parent
- `agent`, the resolved agent definition
- `status`, the current execution status
- `created_at`, `updated_at` and `archived_at`, the timestamps
- `stats` and `usage`, for timing and token usage

Her class needs those ten fields plus `type`, and she can fill the dashboard row from the archive response.